**Is `MyBrowser` ready to deploy as it stands?**

*Anthropic's advanced browser example has a class called `MyBrowser`. Can I paste it in and get a full browser agent with a working URL policy?*

Treat it as a template. `MyBrowser` is a sample driver, a subclass of `BetaAbstractBrowserToolset20260801`, for the browser toolset that is in beta in the Python and TypeScript SDKs. It covers three members: `navigate`, `screenshot` and `left_click`. It also implements `_browser_state` (`browserState` in TypeScript), the state report that every driver needs. Members a driver doesn't implement are sent to the API as disabled.

Two parts are yours to supply. The `backend` object it receives is a placeholder for your own wrapper around a browser automation library such as Playwright. The URL policy shown alongside it is only an example.